**Claude Tag API: 404, no error code. Bad ID or bad setup? How do I tell?**

If the request sets up a channel, check the channel setup conditions first. Then list your workspaces with the same key and headers and no filter. That call names no resource, so its status isolates the cause:

- **`200`:** An ID in the failed request's path, body or query is the problem. It wasn't found, isn't your organization's, or names an Enterprise Grid workspace that isn't set up yet.
- **`404`:** The header `anthropic-beta: experimental-claude-tag-2026-10-21` is missing, or the API isn't enabled for your organization. This beta is for Claude Enterprise organizations only.
- **Any other status:** Fix that error first.